**Worked example: finding Apple's conference call with `voyage-4`**

Semantic search compares a query with documents in a vector space. This Python example uses Voyage AI's `voyageai` package and the `voyage-4` embedding model to pick the document that best answers a question. It assumes that `VOYAGE_API_KEY` holds your key, which `voyageai.Client()` reads automatically.

```python
import numpy as np
import voyageai

documents = [
    "Photosynthesis in plants converts light energy into glucose and produces essential oxygen.",
    "Rivers provide water, irrigation, and habitat for aquatic species, vital for ecosystems.",
    "Apple's conference call to discuss fourth fiscal quarter results and business updates is scheduled for Thursday, November 2, 2023 at 2:00 p.m. PT / 5:00 p.m. ET.",
]
query = "When is Apple's conference call scheduled?"

vo = voyageai.Client()

doc_embds = vo.embed(documents, model="voyage-4", input_type="document").embeddings
query_embd = vo.embed([query], model="voyage-4", input_type="query").embeddings[0]

similarities = np.dot(doc_embds, query_embd)
retrieved_id = np.argmax(similarities)
print(documents[retrieved_id])
```

The first `embed()` call turns each document into a vector and labels the texts with `input_type="document"`. The second call handles the question with `input_type="query"`. It wraps the query in a list and takes element `[0]` to get the single vector back.

Scoring takes one line. Voyage AI normalizes its embeddings to length 1, which makes the dot product equal to cosine similarity, so `np.dot` produces one similarity score per document with no further work. Then `np.argmax` returns the position of the highest score. This is a nearest neighbor search: the document closest to the query in embedding space is treated as the most relevant, and the Apple sentence is the one that answers this question.